**Decoding the `ccr_agent_` prefixes**

`ccr_agent_created`, `ccr_agent_updated` and `ccr_agent_deleted` are Claude Tag events in the Activity Feed, and "agent" in them means a Slack channel or Slack workspace. Names beginning `ccr_agent_proxy_profile_` concern a Claude Tag Bundle, which the feed calls a proxy profile. Names beginning `ccr_agent_proxy_rule_` concern a proxy rule, which is either a domain entry or the hosts and paths that get a Bundle credential.